"Retrieve remote session messages" is the Claude Compliance API endpoint that returns the transcript of one remote session, meaning a Cowork session that runs in an Anthropic-managed cloud environment. The session is identified by `claude_remote_session_id`:

```
GET /v1/compliance/apps/sessions/remote/{claude_remote_session_id}/messages
```

The transcript holds user prompts, assistant responses, and tool calls and results. Thinking blocks and images are not included.